**What do the fields mean in the file from `--load --output`?**

*New to the MCP Inspector CLI. I saved my load test's calls and got lines like this one. Is `startMs` a wall-clock timestamp?*

```json
{"seq":18,"worker":0,"startMs":415.02,"latencyMs":30001.4,"outcome":"error","message":"Request timed out"}
```

It isn't. `startMs` is an offset measured from the start of the run, or from the start of the stage in a stepped run (consecutive stages at rising load levels). `seq` is the call number across the whole run, and `worker` identifies the worker that made the call. The sample call took about 30 seconds and ended in a timeout.

Two modes add a field. A scenario run, which mixes tools, resources and prompts, adds `step` to each line, and a stepped run adds `stage`.